# `disableBypassPermissionsMode` and `autoModeEnabled` in SSH remote sessions

The `disableBypassPermissionsMode` and `autoModeEnabled` keys limit what Claude can run without asking in Claude Desktop. They matter for SSH remote sessions, where the Claude Code engine runs on the remote host. If that engine ends partway through a turn (Claude's work until it finishes responding), Claude Desktop can launch a fresh engine and tell Claude to carry on with nobody at the device. The continued turn inherits the session's permission mode, as far as the managed configuration still allows it, so in auto mode or bypass permissions mode Claude can run commands and call tools without a prompt.